**`claude-lock.json` and testing the Modal demo**

`claude-lock.json` is where `ant apply` records resource IDs, keyed by the file that declares each resource. The Modal demo in `anthropics/claude-quickstarts` is tested from its own directory by reading those IDs, creating a session and watching the app logs:

```sh
lock=../webhook-demo/claude-lock.json
agent=$(jq -r '.resources["./agents/webhook-demo.md"].id' "$lock")
environment=$(jq -r '.resources["./environments/webhook-demo.yaml"].id' "$lock")
ant beta:sessions create --agent "$agent" --environment-id "$environment" \
  --initial-event '{type: user.message, content: [{type: text, text: "Which tools do you have? Try each one."}]}'
modal app logs self-hosted-sandboxes
```

The Sandbox's own `[runner]` lines show in the Modal dashboard under Apps -> self-hosted-sandboxes -> Sandboxes.